Tier 3 of the instrument-data-to-allotrope skill, part of Anthropic's bio-research plugin, is PDF extraction. It applies to instrument files that are available only as PDFs and works in two steps. First the tables are extracted using pdfplumber. Then Tier 2 parsing is applied to them, meaning the skill's flexible fallback parser, which uses column name fuzzy matching, unit extraction from headers and metadata extraction from file structure.